**Decision guide: TAMKO's CEO on the choices in an AI rollout**

David Humphreys is Chairman and CEO of TAMKO Building Products, a shingle manufacturer that rolled Claude out company-wide. In an interview with Anthropic he gave advice to other CEOs, arranged here by the decision each piece addresses.

**How fully to commit.** Humphreys favors total commitment: "Commit to it, burn the ships, and don't look back."

**Where to begin.** His recommended practical first step is data, on the reasoning that "AI is only as useful as what it can see." He tells other leaders to connect their data first.

**What to aim at.** AI should be pointed at the company's most important problems. At TAMKO, an executive steering committee meets every month to make sure spending goes first to the work with the biggest payback.

**Who should own it.** Humphreys advises putting dedicated people on AI. TAMKO assigned real owners as it would for any other operational priority, including an AI Architect inside IT who builds and secures the connections to company systems.

**What to do with a process that works badly.** His warning is direct: "Don't automate a bad process; fix the process first."

**How to spread results.** He recommends celebrating the wins loudly and sharing what works between teams.

**What comes next.** Leaders should then train people, build their trust, and teach Claude the specifics of the business. In Humphreys' view, that is when Claude "stops being a lookup tool and starts telling you how to run."